**I've always treated AI as a tool, like any other software. Does the AI Fluency course recommend a different mindset?**

Yes. "AI Fluency: Framework and Foundations", a Claude Academy course, recommends approaching AI as a thinking partner rather than just a tool. It pairs that mindset with a commitment to four things you maintain as you work: effectiveness, efficiency, ethics, and safety.

The two parts of the recommendation are given together. According to the course, people who treat AI as a thinking partner and also keep those four commitments are well positioned to navigate the future of human-AI collaboration.